# Troubleshooting: Claude Code results that don't carry over

A prompt that worked once for your project still has to be made repeatable. In Claude Code that means saving the prompt as a skill and writing what Claude learned into CLAUDE.md. The first two problems below come from skipping those steps, and the third concerns large changes.

## Claude relearns the same conventions in each session

**Cause:** the conventions were never recorded.

**Fix:** put them in the CLAUDE.md file. Every Claude Code session then opens with that context already in place. A correction can become a rule on the spot:

```text
you keep using default exports when this project uses named exports. add a rule to CLAUDE.md so this stops happening
```

## Only one person knows the prompt that works

**Cause:** the prompt was never saved in a form the team can run.

**Fix:** save it as a skill, which any teammate can invoke as a `/command`. This request produces one named `/precommit`:

```text
create a /precommit skill for this project that runs the linter and tests, then drafts a commit message
```

## A big change touched more files than expected

**Cause:** editing began before anyone saw how far the change would reach.

**Fix for next time:** use plan mode for larger or riskier changes. Plan mode displays the list of files ahead of any edit.

**Fix for now:** narrow the change that was already made.

```text
that is too much. keep only the changes to the validation logic in src/forms/ and undo your other edits
```